Members of a homeowners' association portal share links to meeting minutes, some as ordinary webpages and some as PDFs. The developer has been downloading each PDF herself and attaching it to the request, with a separate code path for webpages.

The web fetch tool on Claude Platform handles both kinds of link. For a webpage, the API retrieves the full text content from the specified URL. For a PDF, the API returns the content as base64-encoded data and processes it like a PDF document attached directly to the request.

She can drop the download step, add the tool to `tools` in the Messages API request, and leave the link in the user's message. An entry such as `{"type": "web_fetch_20260318", "name": "web_fetch"}` serves both formats. Claude then analyzes the fetched minutes and responds, with optional citations.